**Dropping the `./plugins/` prefix from marketplace entries**

When a Claude Code marketplace keeps its plugins under one folder, entries can say `"source": "formatter"` in place of `"source": "./plugins/formatter"`. The short form, called a bare name, works only for one directory name without a slash, so `team-a/formatter` doesn't qualify and must begin with `./`. Sources that begin with `./` are unaffected. To enable bare names, set `metadata.pluginRoot` in `marketplace.json` to a relative path that lies within the marketplace:

```json
"metadata": { "pluginRoot": "./plugins" }
```